**November 2025 milestones for MCP SDK tiers**

Nov 4, 2025 and Nov 14, 2025 were the two calendar dates set for rolling out tiers for Model Context Protocol (MCP) SDKs. The earlier date was for completing the simplified conformance test suite, and the later one was for maintainers' self-assessment and tier applications. First tier assignments were meant to come ahead of the November spec release. Full compliance tests and automatic analysis of SDK issue tracking were planned but left undated. This schedule was the implementation plan of SEP-1730 (SDKs Tiering System, 2025-10-29).